**`refusal` as an exit from an async tool loop**

`refusal` is a stop reason in the Claude Messages API, and receiving it ends an async tool loop early, as `max_tokens` also does. Async tools are tools whose slow work runs in the background while the conversation continues, on models that support them. Code that drives such tools should handle `refusal`. Calls may still be running at that point, so Anthropic's Python example ends them whenever the loop stops:

```python
try:
    run_loop()
finally:
    end_running_calls()
```

Here `end_running_calls()` stops the work and adds a `failed` result to `messages` for each running call, without sending a request.